**Fetching and caching a receiver's consent file**

Felipe is adding webhook delivery to his MCP server. Hundreds of subscriptions point at one gateway, so he wants to download its consent file once with an ordinary HTTP client and mark the whole origin as trusted permanently.

The MCP Events extension (SEP-3415, 2026-10-05) sets limits on that plan. The file is `/.well-known/mcp-webhook-receiver.json`, in which an `https` origin declares the path prefixes that accept MCP webhook deliveries. The server fetches it over the same path it uses for deliveries, hardened against server-side request forgery (SSRF). It MAY cache the document per origin for a bounded period, respecting HTTP caching headers.

The verification it establishes is still recorded per `(principal, url)`, the authorized identity and the callback URL, as with the other verification methods. Felipe keys the document cache by origin and the verification records by that pair.